**Why a Zoom Video SDK audio capture can be silent**

A raw audio capture with no sound in it has a stated cause in the Zoom plugin's guide to raw audio capture for the Zoom Video SDK on Windows: either nobody in the session is talking or everyone is muted. To tell whether muting is responsible, the guide directs developers to look at mute status, which they check through `onUserAudioStatusChanged`.